A hospitality group moves a front-desk manager, Tomás, from one team's access group to another. The engineer who maintains the company's Terraform code edits a single line and wonders whether the existing membership will simply be modified.

It will not. In the Anthropic Terraform provider (public beta), the `anthropic_rbac_group_member` resource ties a User to an RBAC Group through two arguments, `rbac_group_id` and `user_id`, and neither can be updated in place. Changing either one replaces the resource: Terraform destroys it and re-creates it.

```terraform
resource "anthropic_rbac_group_member" "example_rbac_group_member" {
  rbac_group_id = anthropic_rbac_group.example_rbac_group.id
  user_id       = "user_01WxYzAbCdEfGhJkMnPqRsTu"
}
```

Pointing `rbac_group_id` at a different group therefore destroys the old membership and creates a new one. Swapping `user_id` for another person's ID has the same effect.